**How large a file can Claude Code's Artifact tool publish?**

*Question:* I remember the Artifact tool topping out at 16 MiB. I have a 20 MiB page to publish. Do I need to split it?

*Answer:* You don't, provided you're on Claude Code 2.1.348 or later. That release, on December 15, 2026, raised the Artifact tool's limit to 23 MiB for both pages and files. The figure you remember is the old one: before the change, pages and text files could be up to 16 MiB, and other files up to 15 MiB. A 20 MiB page is within the 23 MiB limit. Run `claude --version` to confirm which version you have.